Free, Pro, Max, Ultra, Team, and Enterprise were the six plans that Anthropic listed by name when it said, in the Claude changelog on December 17, 2026, that one beta covered all plans. The beta in question was support for languages other than English in two Claude features: voice mode, in which a person talks with Claude, and dictation, in which a person speaks a prompt.